# Briefing: the Opus tier of the math-olympiad skill

**Subject.** The math-olympiad plugin (anthropics/claude-plugins-official) solves competition math with adversarial verification. This briefing covers the Opus defaults in its file `model_tier_defaults.md`. The assessments of each model are the file's own, and it identifies tiers by family name only.

**Design stance.** Opus is the "Depth" tier. Because each sample is strong, the file invests in a harder adversarial pass. Sonnet, by contrast, is "Balanced," and Haiku relies on width to compensate for per-sample noise, with scaffolding as its source of leverage.

**Verification.** Two groups of verifiers examine an Opus proof. Five general verifiers vote with a threshold of 4 confirms or 2 refutes. Alongside them, one dedicated verifier per pattern in `verifier_patterns.md` mounts a targeted attack, 12 in total. A pattern-specific HOLE FOUND counts toward refute.

**What is distinctive.** Covering all 12 patterns is not unique to Opus. Sonnet sweeps all of them, and Haiku follows them as a checklist that serves as its scaffold. Only Opus gives every pattern its own dedicated agent.

**Rationale.** According to the file, Opus can execute the deep patterns that need real mathematical judgment, and it cites #19 (base-vs-derived) and #22 (mean-first). It calls the 12 dedicated passes the place where the model's capability is best spent, describing the gain as the difference between "be skeptical" and "check THIS specific thing."

**Abstention.** The skill prefers to say "no confident solution" rather than bluff. On Opus it abstains after 5 consecutive revise cycles fail, compared with 3 for both Haiku and Sonnet. The longer allowance reflects trust in the model's ability to eventually fix the proof.